Most questions put to a password-policy checker are simple yes-or-no cases. Its developer, whose company is verified for Claude Mythos 5.2, is hunting for a switch that stops the model from reasoning before it answers, or at least a fixed token allowance for that reasoning.

Claude Mythos 5.2 uses adaptive thinking, and it is always on, so there is no off position. In this mode the model itself decides how much to think. The fixed allowance the developer remembers is extended thinking, the manual `budget_tokens` mode, which belongs to earlier models.

The control to use is the effort parameter, which steers adaptive thinking. Its default for Claude Mythos 5.2 on the Claude API is `high`. Actual latency depends partly on thinking effort, so setting effort deliberately, instead of leaving the default, is the adjustment to test on the simple checks.